**Telling Anthropic's files from your team's**

Authorship of a Transcript or review file follows from its location in the bucket. On Claude Platform, where Enterprise Frontier Safeguards (EFS) customer-owned storage is in beta, Anthropic puts Transcripts under `transcripts/` and spreads Safety Case files across `review-cases/`, `review-summaries/`, and `review-notices/`. Your team writes its responses in a fifth place, closed to writes, changes, and deletions by every Anthropic role. That prefix is `review-responses/`.